Listing or updating what attendees do in Zoom Events takes different OAuth scopes at the event level and the session level. For an event, listing uses `zoom_events:read:list_attendee_actions` and updating uses `zoom_events:update:batch_attendee_actions`. For a session, the matching scopes are `zoom_events:read:list_session_attendee_actions` and `zoom_events:update:batch_session_attendee_actions`. All four come with an `:admin` variant. They are the Attendee Actions scopes in the granular scopes reference of the Zoom plugin in anthropics/knowledge-work-plugins.